**Question:** Writing up our Claude cost-reduction project. Can I headline the best score we saw during prompt tuning?

**Answer:** No. The number to report comes from the final joint confirm, a run of the full (model, prompt, effort) configuration. Re-sample effort around the chosen point at n>=3, using held-out cases if any exist. Before it fires, register three adoption gates:

1. Quality band: the held-out score stays within a named band of the incumbent, your current configuration.
2. Cost margin: strictly cheaper beyond a registered margin, at the stated pricing basis.
3. Mechanism: the predicted cause shows up in the measurements, such as fewer tool calls.

All three must pass. Per-round scores were measured on the data that selected each winner, so they overstate the combined win.